**Cannot evaluate: classifier outside advisory** is a title that the **Claude Approvals** check can show on a GitHub pull request. Claude Approvals reports who still has to approve. The title relates to a placement rule that applies with a policy file in a subdirectory: in that setup, some custom classifiers belong only under `advisory`. The fix is to move the classifier so that it sits under `advisory`.